Two sisters compare screens over coffee. One pays for Claude Max herself, and her chat and Cowork have merged into one place. The other uses Claude through her architecture firm's Team plan and still picks between "Chat" and "Cowork" in the message box. She assumes she missed an update.

The difference comes from their plans. The new Claude experience, which combines chat and Claude Cowork, is rolling out to Pro, Max, and Ultra plans, and it has reached the Max subscriber. On Team and Enterprise plans, it is available where **Chat and Cowork unified** is turned on. The architect gets the combined experience only if that setting is on for her firm. A message box that no longer shows the "Chat" and "Cowork" options is the sign that the new experience has arrived.